`claude-code/workflows/` is a subdirectory of the GitHub repository anthropics/claude-code-playground. It holds end-to-end personal Claude Code setups, which combine the kinds of configuration kept separately in neighboring subdirectories: hooks, `CLAUDE.md` files and `settings.json` settings. Like the rest of the `claude-code/` directory, these workflows come from people on the Anthropic DevRel team and are shared as-is, not as recommendations.